**Where should a Claude Code plugin keep state across updates?**

*I maintain a Claude Code plugin that stores some state, and I need it to still be there after users update. I also ship an agent in the plugin and would like to constrain it. What's available?*

Claude Code 2.1.78 (March 17, 2026) addressed both. It added the `${CLAUDE_PLUGIN_DATA}` variable for a plugin's persistent state, and that state survives plugin updates. When someone runs `/plugin uninstall`, Claude Code prompts before deleting it, so removal of the data is not silent.

For the agent, that release added frontmatter support for three keys on plugin-shipped agents: `effort`, `maxTurns` and `disallowedTools`. Put them in the agent's frontmatter. Your users need 2.1.78 or later for these features.